Priya runs a small tutoring company and wants her iPhone app to host live lessons inside screens her own designer draws, so that the video looks like part of her product. Her developer asks whether Claude has any guidance for that kind of build.

The Zoom plugin does. It is a partner-built Claude plugin in Anthropic's knowledge-work-plugins GitHub repository, made for planning, building and debugging Zoom integrations. Among its skills is an iOS Video SDK platform skill, intended for building custom iOS video experiences with UIKit or SwiftUI, so the developer can work in either interface framework.

To get it, the developer installs the `partner-built/zoom-plugin` directory as a local Claude plugin; the manifest is at `.claude-plugin/plugin.json`. The iOS overview is the file `skills/video-sdk/ios/ios.md`, which also links to Zoom's documentation at https://developers.zoom.us/docs/video-sdk/ios/.